Compaction on demand lets a request ask Claude for a summary, which comes back as a `compaction` content block. On Amazon Bedrock's `bedrock-runtime` endpoint the feature is in beta and is limited to supported models. It is reached by calling the InvokeModel API; the Converse API is not the way to use it. Check that your model is supported on `bedrock-runtime` before building on it.